An HR lead has sent Marisol, who runs legal operations, a progress write-up on the acquired company. She would rather not retype each line into the deal's tracking file, and she suspects that the write-up mentions tasks nobody has logged.

Anthropic's corporate-legal plugin offers an upload update for this, in Mode 4 of its integration-management skill (`/corporate-legal:integration-management --update`). A workstream owner or outside counsel sends a status document, and the attorney uploads it. The skill directs Claude to read the document and match the items it describes to entries in the post-closing integration tracker, using either the counterparty name or the workplan item description. Claude then updates the status fields of the matched entries.

Anything in the write-up that matches no existing tracker entry is flagged, because it may be a new item to add. Marisol's unlogged tasks would come to her attention that way.